A new hire is handed a dispatcher prompt that several teams have edited over the years, and some of its rules seem to contradict each other. The support-desk example plan in anthropics/single-agent-loop-kit, from an audit dated 2026-10-08, goes through a router prompt like that. It calls "Think step by step", found in both the returns and router prompts, old-model scaffolding. The router's "MUST NEVER answer yourself" rule (`router.md:3`) is removed at the first fold, when a subagent first moves into the main agent.

Three conflicts in `router.md` are flagged. Line 17 (orders before shipping) clashes with line 18 (shipping first for timing). Line 19 (returns first even if they ask something else) fights cross-domain requests like golden task t11. Line 22 ("concise") clashes with line 23, a mandatory closing line.